**Finding which period a cost row belongs to**

Cost rows in the legacy Claude Enterprise cost report get their time period from the object around them. That object opens at its `starting_at` timestamp (inclusive), closes at its `ending_at` timestamp (exclusive), and lists its rows under `results`. It is called a time bucket, and each element of the `data` array in the response from `GET /v1/organizations/analytics/cost_report` is one. Both timestamps use RFC 3339 format. This Claude API endpoint, Get Cost Over Time, requires a `read:analytics` key; newly built integrations should use `GET /v1/organizations/analytics/cost` from the Usage and Cost Analytics API.